**Ending the work on an SSH host by taking it off the list**

Work that Claude Desktop is running on an SSH host stops within minutes once an administrator removes the host from the list of allowed hosts. That behavior came to third-party (3P) deployments on 2026-12-15 in v19.28495.1, the release in which SSH sessions in Code left beta and became generally available. Defaults did not change, so a managed install has no SSH sessions until it names hosts. The list in question is `sshHostAllowlist`.